A developer maintaining scripts for a food-delivery company's Slack setup starts drafting extra error handling. An owner is about to lock down manual changes to Claude's settings, and he assumes his calls will start failing or need a different code path.

No such branch is needed. The lock is Claude Tag read-only mode, an organization setting that makes claude.ai and Slack refuse most manual changes by people. Each Claude Tag API endpoint gives the same response whether that mode is on or off. His pipeline, whether scripts or Terraform configuration, keeps calling the API exactly as before and is not restricted by the mode.

The API's usual conditions still apply: it is in beta under the header `experimental-claude-tag-2026-10-21`, and only Claude Enterprise organizations can use it.